A developer designing a weather lookup tool for Claude might want to try it in the Console alongside a prompt. Anthropic added support for tool use there on November 20, 2024. The Claude Platform area that received the support was the Console Workbench, whose address was given as console.anthropic.com/workbench.